Opening a dashboard, building a report and switching between tools are three steps that ShipBob says merchants can skip when they work through Claude. A merchant asks a question and receives the data a report would have held, manages orders and inventory in the same place, and gets answers about fulfillment operations "in seconds." These are ShipBob's claims in the Claude marketplace listing for the ShipBob connector.